**Q: What market pressures was JAKALA under before it adopted Claude?**

Anthropic's case study on JAKALA, a Milan-headquartered data and AI company, names two external pressures. One was a change in how customers find brands: generative AI engines were displacing traditional search, and JAKALA's clients had no established way of measuring how visible their brands were inside those engines. The other was financial, as the economics of labor-intensive delivery were tightening.

Amedeo Guffanti, Global Managing Director of JAKALA's Activation Business Line, described the second risk: "If we did not evolve our delivery model from labor-intensive execution to AI-augmented service, our ability to keep investing in higher-value work for clients would erode."